In a multi-turn agent the system prompt is repeated, and it ends up dominating the total token count. A chart of pass rate against total tokens therefore squeezes all the tested model configurations into one narrow band. To avoid this, the eval-audit-and-sweep skill from Anthropic's "Picking the Right Model" workshop has Claude chart the average number of output tokens per task when it plots a model and parameter sweep.